Tomás, a freelance automation consultant, is filling in a request template in his API testing tool so that a client can remove unwanted Claude Managed Agents sessions. Two header fields are still blank, one for the API version and one for the beta flag, and he does not want to guess the dates.

The call is the beta Delete Session endpoint of the Claude API, `DELETE /v1/sessions/{session_id}`, which permanently deletes a session. Its example requests send these two values:

```
anthropic-version: 2026-10-21
anthropic-beta: managed-agents-2026-04-01
```

The same pair appears in the examples for the Claude API at `api.anthropic.com`, for Claude Platform on AWS, and for Google Cloud (Anthropic managed). Both headers are listed as optional for the endpoint, but every one of those examples includes them, so Tomás copies them into the template exactly as written.